**Q: My Claude for Android subscription is no longer active, but I want a past charge looked at for a refund. What identifying info does support need from me?**

Give the Claude Support team one of two things: the email address associated with your Google Play account, or your GPA order number. The GPA order number appears on your Google Play receipt and has this format:

```
GPA.xxxx-xxxx-xxxx-xxxxx
```

With either identifier, the team can further review the charge and determine whether it's eligible for a refund. This requirement applies to inactive subscriptions that were purchased on Claude for Android.